Editing `System` is not the way to add an instruction mid-conversation in the Anthropic C# SDK. A request that began with `System = "You are a code reviewer."` keeps that value, and the new instruction for Claude travels as an entry of `Messages`, directly after a user message and either at the end or before an assistant turn. That entry is a `SystemMessageParam`, or a `BetaSystemMessageParam` on the beta path.

```csharp
List<MessageParam> messages = [new UserMessageParam { Content = "Review process() in utils.py." }];
// ... first call, assistant reply and next user message are added ...
messages.Add(new SystemMessageParam { Content = "From now on, include type annotations." });
```